Rasa Appiah leads marketing at a business software firm. Her team has rewritten its core pitch, the launch is close, and a conventional round of customer research would take too long.

The august Digital Twins connector for Claude is aimed at her kind of team. It is built for product, marketing and research teams "who need user insight at the speed of the work." august builds digital twins, which it describes as models of a company's users trained on the company's own data. Its listing claims that teams can pressure-test messaging, validate a positioning shift, or get a read on a launch "in minutes instead of weeks." That speed figure is august's claim. To try it on the new pitch, Rasa could interview twins one-on-one, run a focus group or survey a segment directly in Claude.